A newly hired valuation analyst has rewritten her instructions to an AI model five times and is unsure what a good request for a valuation or an earnings read-through should contain. She asks a colleague whether tested wording already exists somewhere.

It does for firms that use Anthropic's Financial Analysis Solution (FAS), a foundation for building financial services AI agents. FAS includes a Financial Prompt Library with prompts for four tasks: DCF modeling, comparable analysis, earnings interpretation and risk assessment. Anthropic describes these prompts as "battle-tested" and says they encode best practices from leading financial institutions. The analyst can take the library's DCF modeling or comparable analysis prompts for her valuation work, and its earnings interpretation prompts when results come out, instead of composing each instruction from nothing.